Back from a three-week holiday, Fatima opens her mobile app project in VS Code and can't find the conversation about push notifications that she left unfinished. It has probably been archived. The Claude Code VS Code extension saves each conversation as a session, and by default it moves sessions to **Archived sessions** after 14 days without activity.

To find hers, Fatima opens either list: **Session history**, through the button at the top of the chat panel, or the sessions list, through the Claude icon in the Activity Bar. She turns off any filters first, then expands **Archived sessions** at the bottom of the list. Archiving doesn't protect a session for good, because Claude Code deletes sessions after 30 days by default, archived ones included.